Clinical Trial Protocol is a skill, a domain-specific workflow for Claude, in the Life Sciences Marketplace for Claude Code (anthropics/life-sciences). Its stated job in the README is to "Generate FDA/NIH-compliant clinical trial protocols for medical devices or drugs." The plugin ID is `clinical-trial-protocol@life-sciences`, and after the marketplace has been added it is installed with:

```bash
/plugin install clinical-trial-protocol@life-sciences
```